**Well-formed rubric criteria**

A well-formed criterion in an eval rubric for a Claude-powered app has two properties. First, it is general: it names the principle behind a complaint. "It shouldn't cite Wikipedia" becomes "cites credible sources", with no domain hard-coded. Second, it is distinct: no other criterion in the rubric scores the same underlying quality. Both properties are checked while the rubric, the set of rules that a grader applies to each output, is being proposed.